Hoping to trim context, the author of a hiking-route planner removed older reasoning from the conversation before each new weather or trail lookup. Cache reuse fell sharply afterward.

The planner runs on Claude Opus 4.8 in the Messages API, where interleaved thinking is on by default as part of adaptive thinking. Interleaved thinking means that Claude can reason after each tool result instead of only once at the start of its turn. As a consequence, more thinking blocks sit between the tool results, and dropping or clearing one of them invalidates more of the cache.

The straightforward approach is to send each response back whole, with its thinking blocks, when returning the next tool result. Before removing any block, the developer should count the larger cache invalidation as part of the cost of that edit.